**Q: Once I have rules and extracted fields in the Claude Cookbook moderation pipeline, how do I get a verdict, and can I see why it was reached?**

Call the rule engine, which is plain Python with no model call. In "Content policy enforcement with Claude", `evaluate` takes the rules, the extracted fields and a placement context dict:

```python
print(
    evaluate(
        active["rules"],
        fields,
        {"country": "US", "state": "NJ", "channel": "display", "advertiser_tier": "managed"},
    ).explain()
)
```

Here `active` is the ruleset in use. The text from `explain()` gives the decision (for example `DECISION: BLOCK`), names the policy clause of every rule that fired, shows expected versus actual for each assertion, as in `state eq 'NJ'  (actual: 'NJ')`, and lists the rules that were out of scope.